**Our finance lead only has the Billing role. Can she be a Linked billing test user, or does everyone need Admin?**

She can be a test user. A test user links an organization in which they hold either the Admin or the Billing role, so Billing is enough on that side, as long as her Claude account's address is on the app's **Test users** list.

The developer's side is stricter. To test and publish an app that uses Linked billing, the Claude Platform OAuth beta feature for billing requests to linked organizations, you need the Admin role in your own organization and an app that's already set up for Linked billing. The Billing role therefore lets her link an organization, but it doesn't cover testing and publishing the app as its developer.